**Q: I came across something called Tana while browsing the Claude marketplace. What is it supposed to do?**

Tana is listed in the Claude marketplace on claude.com with the tagline "Your meetings, decisions, and docs as Claude context." By its own description, Tana turns meetings into shipped work and structured knowledge. The listing is about putting that knowledge to use inside Claude: once Tana is connected, material such as meeting transcripts, decisions, typed documents and action items can feed a Claude conversation. The page carries an "Add to Claude" link and a list of tools, among them `readFullTranscript` and `contextRetrieval`.